**My thinking-block handler ignores everything except `thinking_delta`. Am I dropping anything?**

*Rebuilding Claude's streamed messages by hand, and I assumed a thinking block was only text.*

You are dropping the signature. When the Messages API streams a response with thinking, `thinking_delta` events carry the text of the block's `thinking` field. Then, just before `content_block_stop`, a `signature_delta` event arrives:

```sse
event: content_block_delta
data: {"type": "content_block_delta", "index": 0, "delta": {"type": "signature_delta", "signature": "EqQBCgIYAhIM1gbcDa9GJwZA2b3hGgxBdjrkzLoky3dl1pkiMOYds..."}}
```

The `signature` value is what the API uses to verify the integrity of that thinking block. Both delta types come wrapped in `content_block_delta` events, and the `index` tells you which block they update. Add a branch for `signature_delta` so that your rebuilt block has both its text and its signature.